**Claude Code version 2.0.28**

Version 2.0.28 of Claude Code is the first release that supports Claude Code usage analytics, the feature that lets eligible roles on Team plans, Enterprise plans and the Claude Console monitor how their organization uses Claude Code. The version number matters when a team member is absent from the analytics reports. That person should move to the most recent version of Claude Code, and can do so manually if needed:

```
claude update
```